**Same upload call, different content types. Why?**

*With the Anthropic TypeScript SDK, my `fetch` response upload has a proper type and my read-stream upload doesn't.*

The difference lies in what each object carries. A `File` or `Response` passed directly to `client.files.upload()` is sent with the content type it already has. An upload with no type, and a stream is the typical case, is sent as `application/octet-stream`.

To pick the type yourself, set `type` in `toFile()` or `new File()`:

```typescript
import fs from "node:fs";
import Anthropic, { toFile } from "@anthropic-ai/sdk";

const client = new Anthropic();

await client.files.upload({
  file: await toFile(fs.createReadStream("/path/to/file"), undefined, {
    type: "text/plain"
  })
});
await client.files.upload({
  file: new File(["hello"], "note.txt", { type: "text/plain" })
});
```